Genealogy hobbyists ask a family-history agent to trace an ancestor, and Claude searches one archive after another. To fill the wait, the developer rotates canned phrases such as "Still digging…" that have nothing to do with the actual search.

Progress updates on Claude Platform replace that workaround. They are short notes that Claude writes between tool calls, covering what it found and what comes next. Because Claude writes them during the task, they describe the real state of the work.

The app shows each update as a status line above the results area and swaps it for the next one as tool use continues. Claude's reasoning stays hidden throughout, so the hobbyist follows the search without reading through its thinking. This suits long agent tasks in which users cannot otherwise tell what is happening.